**I searched our compliance activity export for environments of type `cloud` and `self_hosted` and got nothing. Where did they go?**

They appear under other names. The environment activities of the Compliance API (`GET /v1/compliance/activities`) use their own values for the `type` inside `config`, and there are three:

- `anthropic_cloud` is an environment hosted by Anthropic. The Claude API calls this type `cloud`, and Claude Code calls it a cloud environment.
- `byoc` is a self-hosted environment running on the customer's own infrastructure, which is type `self_hosted` in the Claude API.
- `bridge` is an environment representing a machine the customer runs, such as a laptop.

Search for `anthropic_cloud` in place of `cloud` and `byoc` in place of `self_hosted`. You will find `config` on the `environment_created` and `environment_deleted` activities.